**Installing math-olympiad**

math-olympiad, the Claude Code plugin that solves competition math problems with adversarial verification, is installed with a single command given in its README:

```
/plugin install math-olympiad@claude-plugins-official
```

The part before the `@` is the plugin's name, and the part after it, `claude-plugins-official`, is the name of Anthropic's marketplace for Claude Code that offers the plugin.